A healthcare organization that wants Claude in Slack has to plan around one limit: protected health information (PHI) must never reach a channel, a direct message or a connected tool that Claude can read. The reason is contractual coverage. The app that brings Claude into Slack channels, called Claude Tag, falls outside Anthropic's Business Associate Agreement (BAA), so it suits PHI-free work only.